`usage.cache_creation` is an object, or null, in a Claude Messages API response that breaks cached tokens down by TTL, the cache entry's time to live. `ephemeral_5m_input_tokens` is the number of input tokens used to create the 5 minute cache entry, and `ephemeral_1h_input_tokens` is the number used to create the 1 hour cache entry. Each field defaults to 0.

```json
{
  "cache_creation": {
    "ephemeral_5m_input_tokens": 300,
    "ephemeral_1h_input_tokens": 0
  }
}
```